An engineering lead usually runs her Claude Code agent team with its normal display. For one afternoon's walkthrough she wants the teammates shown through tmux, and she doesn't want to edit a saved setting and restore it afterward.

The Claude Code CLI flag `--teammate-mode` sets how agent team teammates display. It accepts four values: `in-process`, `auto`, `tmux`, and `iterm2`, with `in-process` as the default. For the walkthrough she launches with:

```bash
claude --teammate-mode tmux
```

The flag overrides the `teammateMode` setting for that session, so her saved choice applies again on the next launch without the flag. A colleague who works in iTerm2 would pass `iterm2` the same way, and `claude --teammate-mode auto` selects the `auto` mode.